Suppose a user once added a file to a project that belonged to a colleague in the retired web app. After that user brings their data into Claude Desktop, the file will not be among what came across. Omissions of this kind are why an agency should not treat the Claude for Government Web import as a full record of what someone did in Claude for Government Web.